**Claude API refused my beta header. Next move?**
*Got a 400 mentioning `anthropic-beta`. Need options.*

The error text itself names two:

```text
Please consult our documentation at platform.claude.com/docs or try again without the header.
```

The first is to look up the feature at platform.claude.com/docs and confirm the exact beta name. The second is to resend the request with no `anthropic-beta` header, which means going without the experimental feature that the header would enable. Dropping the header doesn't suit every endpoint: some beta APIs require a specific value on every request, for example `managed-agents-2026-04-01` on `/v1/agents`, `/v1/sessions` and `/v1/environments`. Also keep in mind that a correctly spelled name triggers this error when your organization has no access to that beta.